**A reviewer approved a workflow tool call hours late and Managed Agents returned 200. So the tool executed, right?**

Not necessarily. In Claude Managed Agents (beta), a tool confirmation that comes too late returns 200, and that status doesn't mean the tool ran. Late answers happen because the server archives the threads in which a workflow run's agents work. Tool results behave differently from confirmations: once the thread is archived, a result for one of its calls has no effect and can return 400. When a tool result gets a 400, look up the call's thread in the session's thread list; the call event's `session_thread_id` names it. A status of `terminated` means the result arrived too late, and you should drop it.